An engineer has to gather provider manuals for Texas, Florida and Michigan by Friday and wonders whether a command-line download will be enough or whether he must automate a browser.

For these three, `curl` is enough, according to REFERENCE-DATA.md in the fraud-detection skill of Anthropic's `anthropics/healthcare` repository, which groups state Medicaid policy sites by architecture. About 30 states publish per-chapter or per-service PDFs that `curl` fetches directly. TX, FL, PA, IL, NC, VA, WA, AZ and MA are among them. The URL pattern for each one is in its config, `state-policy/<st>.json`.

Michigan is different, as is Wyoming. Each publishes one monolithic PDF. He still fetches it with `curl`, but there are no separate chapter files, because chapters are `#page=` anchors inside that single document.